**The `anthropic-storage-` CloudFormation stack**

`anthropic-storage-<RoleDigest>` is the name of the CloudFormation stack for a customer-owned Amazon S3 bucket in Enterprise Frontier Safeguards (EFS, beta). A setup with fixed role names uses `anthropic-storage-<organization ID>`. The name appears in your deploy command. Deleting the stack removes Anthropic's access and keeps the bucket and its key. Deploying the template again doesn't restore that access, so contact your Anthropic account team before you select the bucket for a workspace again.